Most of the services that a crop-insurance quoting tool talks to accept "add one entry" calls, so its developer drafts a request that contains only the new IPv6 range for a field office, `2001:db8::/48`. The organization's Claude IP allowlist already holds `198.51.100.0/24` and `203.0.113.0/24`.

The IP allowlist endpoint of the Claude Admin API, a beta feature, does not append. A write replaces the whole list, and any range left out is removed, so one request can block the organization's users and its other systems. Adding the third range means sending all three. With the Python SDK:

```python
import anthropic

client = anthropic.Anthropic()
current = client.beta.organization.ip_allowlist.retrieve()

client.beta.organization.ip_allowlist.update(
    ip_ranges=["198.51.100.0/24", "203.0.113.0/24", "2001:db8::/48"],
    ip_ranges_version=current.ip_ranges_version,
)
```

The read comes first because it shows which ranges exist and supplies the required version.